Late on a Friday, Marek's media-processing service threw "unknown enum value" after Claude ran a shell command. He had reused a four-value list of failure reasons written for Python runs.

Bash failures in the Claude Messages API have five. Inside a `bash_code_execution_tool_result` block, a failure is a `bash_code_execution_tool_result_error` object, and its `error_code` is one of `invalid_tool_input`, `unavailable`, `too_many_requests`, `execution_time_exceeded` or `output_file_too_large`. The first four also appear on `code_execution_tool_result_error`, the error object of the code execution tool. The fifth, `output_file_too_large`, is the one that Marek's list lacked. He should give bash errors their own five-value enum and use it when he rebuilds these blocks for `POST /v1/messages`.

```json
{
  "type": "bash_code_execution_tool_result_error",
  "error_code": "output_file_too_large"
}
```